If `kubectl` commands in a Claude Code self-hosted `spawn-runner` hook connect to `localhost:8080` and ignore the pod's service account, look for the `--request-timeout` flag, which has that effect in a pod that has no kubeconfig file. Leave the flag off there. When you set up on-demand runners for the self-hosted Agent Proxy (public beta) on Kubernetes and want a time limit on those commands, wrap them from outside instead and convert exit status 124 to exit 1, which lets the session retry. The wrapper is the `timeout` command, as in `timeout 10 kubectl -n claude-runners get networkpolicy claude-runner-egress`.